**What open workflow runs report at the spend cap**

Suppose a Claude Managed Agents (beta) session has three workflow runs open, one of them already idle, when its spending at public list rates reaches the session budget. The rule covers every open run that is not yet idle, which here means the other two. Each of them gets its own event on the stream, with the type `workflow_run.status_idle`.